A freelance developer has blocked out a morning to build a Zoom chat assistant for a client who runs a tutoring business. He needs to know what to collect beforehand so that he isn't stalled halfway through.

He is following "Chatbot Setup - Complete Working Example", the guide in the team-chat skill of the Zoom plugin, a partner-built Claude plugin in the anthropics/knowledge-work-plugins repository. It lists three prerequisites:

- a completed Environment Setup
- five values: the Bot JID (the bot's address), Client ID, Client Secret, Account ID and Secret Token
- a `.env` file created with those credentials

The example code depends on these values. The Client ID and Client Secret are exchanged for an access token, the Bot JID identifies the sender of each message, and the Secret Token is used to verify incoming webhook signatures.